Midway through a research interview on Claude Max, a nurse gives a candid account of how her working days have changed. She pauses and asks herself whether her own words could appear in something public, or whether only overall results would.

She is using Anthropic Interviewer, a research survey tool on Claude Free, Pro and Max. For sessions completed on or after March 23, 2026, two kinds of publication are possible. Anthropic may publish and share research summaries that are aggregated or de-identified. Anthropic may also publish and share a participant's own responses in de-identified form, consistent with the choices the participant makes during a session, where applicable. For the nurse, this means her de-identified words could be published, so any choices offered to her during the session deserve careful attention before she makes them.